An identity engineer is extending the company's start-up script so that it performs a full single sign-on exchange every time a program starts. The exchange takes several seconds on a good day, and longer when the network stalls.

That design is too slow for a Claude Code corporate launcher, the script named in `CLAUDE_CODE_PROCESS_WRAPPER` (v2.1.208 or later, ignored on Windows). The launcher has about three seconds to reach `exec`, and that limit applies to each run. Delays also add up, since one background session can run the launcher three times in series before producing its first output.

He should move slow work such as the sign-on exchange off the critical path by doing it lazily or serving it from a cache. Every step that waits on the network needs a time limit of its own.